**Q: I inherited a Claude API service built on an SDK tool runner. How can I find out whether it already sends only the new messages each turn?**

The feature you're describing is a message thread: each call after a conversation's first sends only its new messages, using the `thread` field. To find out whether it's active, inspect a request as it is actually sent.

Reading the application code isn't enough, because an SDK helper or tool runner can add `thread` itself. Your service could be using threads even though nobody on the previous team wrote that field. Capture an outgoing request and look for `thread` in it. If it's there, threads are already on, and adding them isn't a new speedup.